The engineering manager of a small health software team keeps falling behind whenever a new language model comes out. Getting each release into production takes her team a long time, and she is looking for a peer company that described how it keeps up.

Carta Healthcare offers one account. The company runs Claude in its Lighthouse platform for clinical data abstraction and accesses Anthropic's models through Amazon Bedrock. Andrew Crowder, VP of Engineering at Carta Healthcare, described the result: "Carta Healthcare's implementation of Anthropic models via Amazon Bedrock has allowed for rapid and secure deployment of the newest models." His statement credits the Bedrock implementation with two things, speed and security, when the company moves to newly released Anthropic models. The manager can cite it as Crowder's assessment of Carta Healthcare's own experience with that setup.